**Q: Is `anthropic-java-foundry` on its own enough for calling Claude in Microsoft Foundry? Fresh Gradle project, Java.**

Declare two artifacts: the base `com.anthropic:anthropic-java` and the Foundry-specific `com.anthropic:anthropic-java-foundry`. Anthropic's documented Gradle and Maven examples use version 3.27.0 for both. In Gradle:

```kotlin
implementation("com.anthropic:anthropic-java:3.27.0")
implementation("com.anthropic:anthropic-java-foundry:3.27.0")
```

A Maven build lists the same pair as two dependencies, each with group ID `com.anthropic` and version `3.27.0`, using the artifact IDs `anthropic-java` and `anthropic-java-foundry`.

Microsoft Entra ID authentication adds a third dependency, the Azure Identity library `com.azure:azure-identity`. Use its latest version on Maven Central; the 3.27.0 number belongs to the two Anthropic artifacts.